When an accountant needs quarterly taxes or a 1099 list, the skill to call in Claude's Small Business plugin is `/tax-prep`, which first confirms that the books are closed. When the need is closed books, a refreshed cash forecast and a close packet, the skill is `/close-month`. Both run `month-end-prep`. The tax skill pairs it with `tax-season-organizer`, while the month-closing skill adds `cash-flow-snapshot` and `report-builder`. The plugin is available on Pro, Max, Ultra, Team and Enterprise plans.